**How long is the server certificate from the MCP tunnels setup tool good for, and can I shorten it?**

It lasts 90 days by default, and you can change that. The server certificate is the one that the tunnel proxy presents during inner TLS. In MCP tunnels on Claude Platform (research preview), the `--cert-duration` flag sets its validity period, with a default of `2160h`.

Two commands take the flag: `setup init`, which generates the certificate during setup, and `setup renew-cert`, which issues a replacement. This Docker Compose example requests a 30-day certificate:

```bash
docker compose run --rm setup renew-cert --output=dir:/path --cert-duration=720h
```

The flag describes the server certificate. The CA that the setup component generates has 5-year validity.